A phase of a Claude Managed Agents workflow (beta) can contain repetition. The workflow is a program that an agent writes to run many agents, and a phase is a named stage of its run. Inside a phase, the program can repeat work and choose its next step from what an agent returned. One use is a revision loop, in which a draft is revised until a review passes or a set number of rounds is used up.